Scheduling shifts for a 300-nurse hospital is a heavy optimization, and a staffing product asks Claude to solve it in one long-running script. The run gets cut off before any schedule appears.

Time limits in the Claude API's code execution tool explain this. A tool call that runs past the maximum execution time returns an error whose `error_code` is `execution_time_exceeded`. With programmatic tool calling, where tools are called from within the sandbox, each REPL cell (one piece of code run in the interpreter) also has a 90-second wall-clock limit.

Programmatic tool calling comes with tool version `code_execution_20260120` or later. It isn't available on Claude Haiku 4.5, where the newer versions behave like `code_execution_20250825`.

The product should watch for that error code and prompt Claude to solve one ward at a time, saving partial schedules to files so that each step stays short.